**Timeline check: when did self-hosted sandboxes show up, and was AWS included from the start?**

AWS came ten days later. Self-hosted sandboxes became available for Claude Managed Agents on May 19, 2026, as an alternative to running tool execution in Anthropic's infrastructure. They reached Claude Platform on AWS on May 29, 2026. Claude Platform on AWS is the offering that provides the Claude API on Anthropic-managed infrastructure through AWS, with AWS billing and IAM authentication. The May 29 release also brought new IAM actions and a managed policy called `AnthropicSelfHostedEnvironmentAccess`, which are worth reviewing when you set up a self-hosted sandbox on that platform.